**Q: I'm new to the Claude API memory tool. How should I word a task so that my agent leaves notes for its next run?**

State where the notes go and that a later session will use them. The memory tool (`memory_20250818`) gives Claude file operations on a `/memories` directory that your application stores. The Python memory demo in the Claude Cookbook's context engineering notebook uses this prompt for its first session:

```python
S1_TASK = """Compare four model organisms for aging research: C. elegans, mouse,
killifish, and yeast. For each one, summarize lifespan, genetic tractability,
and translational relevance. Read the review documents and save your
comparative findings to /memories so a follow-up session can build on them."""
```

The closing clause carries both parts: `/memories` is the location, and the follow-up session is the purpose. In the recorded run, the agent read the four reviews and then created one Markdown notes file in that directory.